Who runs the containers behind an agent's sessions? When those containers live in Anthropic's infrastructure, the developer does not build machinery to scale them, manage their lifecycle or orchestrate the work, since Anthropic takes care of all three. What the developer writes is the reusable configuration template that the containers are spun up from. Claude Managed Agents calls this template an environment, and every session refers to one through `environment_id`.